If a file-editing assistant is prototyped on the Claude API and later deployed through Microsoft Foundry, the tool it depends on is offered in both places. The same holds for Claude Platform on AWS, Amazon Bedrock, Amazon Bedrock (bedrock-runtime), Claude Models on Google Cloud (Google managed) and Claude Models on Google Cloud (Anthropic managed). That makes seven platforms in total, and all of them support the text editor tool, which Claude uses to view and change text files.